**Sizing the token limit for a very short answer**

A one-letter reply seems to need a limit of one token, and that works on Claude Opus 4.5 with a prefill (a final `assistant` message such as `The answer is (`). The letter isn't the only cost on a Claude model whose thinking is always on, like Claude Fable 5.2, or on by default, like Claude Opus 5. There, the tokens spent on thinking are counted against the same limit, the Messages API `max_tokens` parameter, so set it to cover the full response.